**Decision guide: which prompting technique fits your problem with Claude?**

The choices below hold for current Claude models, including Claude 4.6 and later and Claude Haiku 4.5.

| What you need | What to do |
| --- | --- |
| Behavior and tone suited to your application | Assign a role in the system prompt |
| A particular output format, tone, or structure | Add examples |
| Examples kept distinct from directions | Wrap them in tags |
| A rule that conveys your goal | State the reason behind it |
| A mixed prompt read without ambiguity | Tag each kind of content |

**Choose a role** when the whole interaction needs focus. A line as short as "You are a helpful coding assistant specializing in Python." has an effect.

**Choose examples** when you can show the target. This technique, known as few-shot or multishot prompting, is one of the most dependable controls over output, and a handful of well-made samples makes results more accurate and more consistent.

**Choose example tags** once samples are in the prompt. A single sample sits in `<example>`, and several are grouped under `<examples>`, so that Claude does not confuse them with instructions.

**Choose an explanation** over a bare command. For a voice product, "NEVER use ellipses" works less well than this wording: "Your response will be read aloud by a text-to-speech engine, so never use ellipses since the text-to-speech engine will not know how to pronounce them."

**Choose XML structure** when instructions, context, examples, and variable inputs share one prompt. Tags like `<instructions>`, `<context>`, and `<input>` help Claude parse it unambiguously.